**I've been writing `name==version` for every entry in my Claude Managed Agents `packages` config. That syntax is universal there, yes?**

It isn't: `==` is the `pip` form. In a Claude Managed Agents (beta) cloud environment, the way you pin a version depends on the package manager. `cargo` and `npm` use `@`, `gem` uses `:`, and `go` takes a module path such as the one below. `apt` installs system packages through apt-get, for example `"graphviz"`. This Python SDK config fragment shows one entry per manager:

```python
"packages": {
    "apt": ["graphviz"],
    "cargo": ["hyperfine@1.18.0"],
    "gem": ["rails:7.1.0"],
    "go": ["golang.org/x/tools/cmd/goimports@latest"],
    "npm": ["express@4.18.0"],
    "pip": ["sqlalchemy==2.0.30"],
},
```

Under `limited` networking, also set `allow_package_managers` to `true`, or the API rejects the request with a 400 error.